Ines is building two Claude Code plugins side by side: a helper plugin that talks to her company's ticket system, and a triage plugin that calls the helper. Every time she changes the helper, she publishes it to the team marketplace and reinstalls it just to see whether the triage plugin still works.

She can skip that loop with the `--plugin-dir` flag. A plugin dependency is another plugin that your plugin relies on, and Claude Code accepts a local copy of it. She starts Claude Code from her shell and passes the flag once for each plugin:

```bash
claude --plugin-dir ./my-dependency --plugin-dir ./my-plugin
```

The local copy of the helper satisfies the entry in the triage plugin's `dependencies` array, so Ines doesn't have to install the helper from its marketplace while she develops both.